**When a cite covers only part of an impeachment**

Opposing counsel can undo a confrontation by asking the witness to read more of the surrounding transcript, and a citation that backs only part of an impeachment point invites exactly that. Suppose the outline claims the witness said three things but the cited page shows just the last. The fix is to give each statement its own transcript page or to cut the claim down to what the page shows. Anthropic's litigation-legal plugin makes this a rule in its deposition-prep skill: pinpoint cites must support the whole proposition.